**My shell exports `ANTHROPIC_BASE_URL` pointing at our gateway. Logging out of the `ant` CLI only deletes local files, so that can't matter, right?**

That stopped being true in `ant` 2.9.0. `ant auth logout` deletes the active profile's tokens (`--all` deletes every profile), and from 2.9.0 it revokes them as well. The revocation goes to the profile's saved `base_url`, or failing that to `ANTHROPIC_BASE_URL`, so a proxy or gateway named in the variable would receive your tokens.

Strip the variable for that command:

```sh
env -u ANTHROPIC_BASE_URL ant auth logout
```

PowerShell lacks `env`. Run this in a new window, because it clears the variable for that window:

```powershell
$env:ANTHROPIC_BASE_URL = $null; ant auth logout
```